A tabletop role-playing site wants the narrator agent's words printed to players as the story unfolds. Its developer tried echoing the whole event object from PHP and got nothing readable.

With Claude Managed Agents in the PHP SDK (`$client->beta` namespace), what the agent says arrives as an `agent.message` event. The words are not a single string on the event. They sit in `$event->content`, a list of blocks, each carrying a `type`. Walk that list and print `$block->text` only where `$block->type === 'text'`:

```php
foreach ($stream as $event) {
    match ($event->type) {
        'agent.message' => array_walk(
            $event->content,
            static fn($block) => $block->type === 'text' ? print($block->text) : null,
        ),
        default => null,
    };
}
```

In this loop `$stream` is the session's event stream, opened with `$client->beta->sessions->events->streamStream()` and a streaming Guzzle transporter. Blocks of any other type, and all other events, are passed over.